Three arguments can follow the command that drafts a demand letter from a completed intake in the litigation-legal plugin of anthropics/claude-for-legal: a slug, a `--skip-gate` flag and a `--version=N` flag. The slug is the placeholder that also appears in the plugin's per-letter folder path. Written out, the command and its arguments are:

```
/demand-draft [slug] [--skip-gate] [--version=N]
```

The skill behind this command is demand-draft.